Keys without an organization of their own cannot omit the target when downloading a plugin archive; they always have to state which organization to read. An ordinary key, such as an Admin API key with `read:plugins`, can name only the organization it belongs to and gets a 404 for any other. Reaching child organizations takes a parent-wide `read:org_audit` or `read:compliance_org_data` key. The setting behind these rules is the `organization_id` query parameter of the Claude Enterprise Plugins API's Download Plugin Version Archive endpoint.